**I'm new to the Claude Code extension for VS Code. While dictating I got `Dictation stopped: this panel was hidden`. Did I lose what I said?**

The words recognized up to that point are safe. That message tells you the VS Code extension ended your recording, and so do these two:

- `Dictation stopped: no speech recognized for 60 seconds`
- `Dictation stopped at its 10-minute limit`

In all three cases, whatever was already transcribed remains in the prompt box and is not sent. To keep dictating, click the microphone button again. Recording limits are shorter while the panel is hidden, so keep it visible as you speak.